**Research and information gathering with Claude**

Research is something Claude's latest models, such as Claude 4.6 and later models, handle effectively: they can find information in multiple sources and synthesize it. Anthropic's prompting advice adds two steps for the best results. One is to provide clear success criteria, which means defining what a successful answer to the research question looks like. The other is to encourage source verification by asking Claude to confirm information across multiple sources.